Generic answers are what AIs tend to produce when they lack context about a scientist's work. Handing that work over should come after two decisions: how the collaboration with the AI will go, and which data you are comfortable sharing. Both points are taught in the opening sections of Claude Academy's beta course AI Fluency for Scientists.